**Q: `destructiveHint` already defaults to true in the Claude Agent SDK, so I never need to set it myself. Right?**

Not in every case. `destructiveHint` is a Boolean tool annotation stating that a custom tool may perform destructive updates, and its default is `true`. The exception is a tool whose `permission_policy` is `always_ask`, the setting that lets calls reach your `canUseTool` approval callback. That field is TypeScript-only and requires Agent SDK v0.3.301 or later. For `always_ask` calls, an unset `destructiveHint` counts as `false`, so set it to `true` explicitly on any tool you mark that way. Pass this as the fifth argument to `tool()`:

```typescript
{ annotations: { destructiveHint: true } }
```

Leaving it unset has a practical effect in `auto` or `plan` permission mode, where the auto mode classifier can then approve some `always_ask` calls in place of your callback.